**Keeping, replacing or clearing a federation rule's descriptive text**

Three outcomes are possible for the descriptive text of a Claude API federation rule during an update. Leave the field out and the text stays as it was. Provide a new string of up to 2000 characters and it takes the old one's place. Pass `null` and the text is wiped, with an empty string being what is stored. The field is `description`, part of the Update Federation Rule request body.

```json
{
  "description": "Used by the production deploy pipeline"
}
```